General counsel at an occupational health screening company has one question before employee exam results flow to the Claude API: can the contract terms be changed? The engineers would rather click through something today.

The answer decides how the company sets up HIPAA readiness, the Claude API arrangement for handling protected health information (PHI) under a Business Associate Agreement (BAA). If Anthropic's standard BAA is acceptable and the organization is eligible, an admin can enable HIPAA readiness directly in the Claude Console. If counsel requires a negotiated BAA, the company should work with its Anthropic account team instead.

One check comes first. If Anthropic holds a record that the organization doesn't process PHI, both routes are closed. Anthropic adds that record when a company makes the confirmation to get Enterprise Frontier Safeguards (EFS). Either way, enablement is permanent and covers the whole organization.